A coffee subscription company keeps its own table that pairs each host rule with an ID. One rule is missing from the table, so the provisioning job tries to create it and receives a conflict. How can the job learn the ID of the rule it collided with?

The error itself carries the answer. In the Claude Tag API (beta; Claude Enterprise organizations only), these rules are a Bundle's domain entries. A request that adds or updates an entry so that it has the same `match` and `action` as another entry in the Bundle returns status `409` with code `domain_already_exists`:

```text
another Bundle Domain of the bundle has the same match and action
```

The ID of the existing entry is in `error.details.domain_id`. The job can read that field and fill in the missing row of its table.